**Q: Message threads plus fallbacks: once the backup model answers, do later thread turns stay on it automatically?**

No. The behavior you're describing is sticky routing, in which the Claude API sends later requests for a conversation directly to the fallback model that answered. It belongs to server-side fallback (beta, header `server-side-fallback-2026-07-01`), which retries refused requests on another model. A request that continues a message thread never starts sticky routing and never uses it. A fallback on such a request sets up no route for later turns, and an existing route isn't applied to it either. Keep in mind as well that the API might skip a fallback model on a message thread.